**Questions and answers about Social Media & Scheduling - Automations.app**

*What is it, and where is it found?*
It is a plugin, and it appears among the plugins in the Claude marketplace on claude.com. The claims below come from its listing there.

*How many skills does it have, and what are they for?*
The plugin has 10 skills. Their stated purpose is planning social media content and social media scheduling.

*Which social networks does it write posts for?*
Twelve are named. Alphabetically, they are Bluesky, Facebook, Instagram, LinkedIn, Mastodon, Pinterest, Reddit, Snapchat, Threads, TikTok, X (Twitter), and YouTube.

*What does it offer for scheduling?*
According to the listing, Social Media & Scheduling - Automations.app builds a social scheduling calendar, meaning a calendar that lays out when posts are planned.

*Can the work be exported?*
Yes. The listing says that the plugin exports a CSV, a file of comma-separated values, and it calls that file "review-ready."

*Does it measure anything?*
Tracking is part of the description, which names clicks, signups, and sales as the things that the plugin tracks. The listing puts the calendar, the export, and the tracking together in one sentence: "Build a social scheduling calendar, export a review-ready CSV, and track clicks, signups, and sales."